To decide what to deal with first on a given day, a user can ask Claude for a short summary of outstanding accounting items. The summary pulls together overdue invoices, open quotes and pending orders and ranks them by what matters most. This rundown is one of the key features that the Claude marketplace listing attributes to the Zoho Books plugin, which connects Zoho Books to Claude.